**New to this: when I add an MCP server mid-chat, where does the URL and auth token go? Inside the system message?**

Keep both in the `mcp_servers` request parameter. With the Claude Messages API beta for adding an MCP connector server mid-conversation, the `tool_addition` block in your system message only names the server through `mcp_server_name`. It never holds a URL or a token. The connection entry looks like this:

```json
{
  "type": "url",
  "url": "https://mcp.example.com/calendar",
  "name": "calendar",
  "authorization_token": "YOUR_TOKEN"
}
```

The `definition` in the `tool_addition` block then refers to that server by name:

```json
{ "type": "mcp_toolset", "mcp_server_name": "calendar" }
```

Send the beta header `inline-tools-2026-09-15` together with one of `mcp-client-2026-09-15` or `mcp-client-2026-11-21`.